"Claude IT Setup for Nonprofits", an on-demand webinar from Anthropic, breaks the setup of Claude into five phases and presents them in the order an administrator should run them. Identity and sign-in comes first, followed by data settings, then features, then launch. The fifth and last phase is bringing existing accounts into the organization.